Felix upgraded his retail company's Claude apps gateway past Claude Code v2.1.284, the version from which Claude Desktop's model picker offers a 1M context option. Most models gained it, but two entries in his `models` list did not.

Two conditions withhold the automatic option. The first is that an upstream able to serve the entry maps it to a model without 1M support. This counts even for an upstream the gateway reaches only on failover, so Felix checks his backup provider's mapping as well as the primary one. The second is that neither the entry's `id` nor any of its `upstream_model` values names a Claude model. His custom alias, routed to an application inference profile ARN, fits that case. For the alias he can add a second entry with `[1m]` appended to the ID, but only if his upstreams serve that model at 1M.